**I remember that switching models mid-turn did nothing until the next turn. Is that still how it works?**

That was the behavior before Claude Code v2.1.212, when a mid-turn switch waited for the next turn. On v2.1.212 or later, changing `model` with the TypeScript Agent SDK's `Query` method `applyFlagSettings()` applies during the current turn. The response Claude is already generating finishes on the old model. The rest of the turn, starting with the next call Claude Code makes to the model, uses the new one.

```typescript
const q = query({ prompt: messageStream });
await q.applyFlagSettings({ model: "claude-opus-4-6" });
```

Subagents keep their own model, so the switch doesn't reach them. The method is only available in streaming input mode.